`files.Err()` reports an error from a file listing in the Anthropic Go SDK, where `files` is the iterator that `client.Beta.Files.ListAutoPaging` returns for a Claude Managed Agents (beta) session. It is consulted one time, after the loop has finished. Inside the loop, `files.Next()` moves forward and `files.Current()` yields the file at that position. The iterator takes care of pagination, so the loop contains no paging logic.

```go
for files.Next() {
    f := files.Current()
    fmt.Printf("%s %q\n", f.ID, f.Filename)
}
if err := files.Err(); err != nil {
    panic(err)
}
```